An operations engineer at an online tutoring company has a lopsided failure. Her server can ask Zoom for data without trouble, but it never reacts when something happens on Zoom's side.

The "Fast Decision Tree" in the Rivet SDK runbook of the partner-built Zoom plugin (Anthropic's `anthropics/knowledge-work-plugins` repository) has a branch for this. In a `@zoom/rivet` app where the API works but events fail, the cause is a wrong endpoint URL, port or path, or a bad webhook token.

The expected path is `/zoom/events`, exposed for each active receiver endpoint. She should compare the URL, port and path in her Marketplace subscription settings with what the module actually serves, remembering that ports are noted per module. She should then check `webhooksSecretToken`, the credential used for webhook verification and required for receiver flows.